"Not sooner than June 9, 2027" is the retirement commitment for Claude Mythos 5, the verification-required model whose Claude API ID is `claude-mythos-5`. A developer who wants the matching commitment for a different Claude model, such as Claude Opus 5.6 or Claude Fable 5, does not need a separate reference for each one. Retirement commitments for every Claude model are collected, next to each model's lifecycle status, on the Claude Platform documentation page named "Model deprecations".